**`ssh.bitbucket.org` remotes in Claude Code telemetry**

`ssh.bitbucket.org` is a Bitbucket Cloud host that Claude Code treats as equivalent to `bitbucket.org` when deriving its `vcs.*` repository attributes for OpenTelemetry. A remote on either host produces the same values, even though the hosts differ. Before v2.1.335, such a remote's `vcs.repository.url.full` used the host `ssh.bitbucket.org`, and `vcs.provider.name` was omitted. The attributes are exported only when `OTEL_METRICS_INCLUDE_REPOSITORY=true` is set.